Lenders, investors, servicers, rating agencies and regulators are the five groups that, according to Trepp, rely on its intelligence. The company says an AI can reach that same material through one entry point, organized in three layers: data, knowledge and analytics. That entry point is the TreppMCP connector, which Trepp lists on the Claude marketplace.